`billing-prep` is one of four skills in the Referent plugin, a Claude marketplace plugin for law firms. It assembles and reviews a pre-bill in Referent, meaning the bill as it stands before an invoice goes to a client. The listing says its work includes collecting unbilled time and disbursements, auditing narratives, and flagging write-off candidates.